**Q: Honestly, I just want a letter. Why does the claude-for-legal demand-draft skill make such a fuss before it drafts anything?**

The pause is deliberate. The demand-draft skill, part of the litigation-legal plugin in anthropics/claude-for-legal, says that most of its value lies in refusing to draft until four things have been consciously addressed: privilege, waiver, admission and settlement-communication posture. It names the failure mode it is guarding against as "a letter that waives privilege or constitutes an admission because no one paused to check." A demand letter goes to the counterparty, so the skill puts these questions ahead of drafting, in what it calls the pre-draft gate.